**Reading earnings briefings and integrated reports from an AI app**

Financial results briefings, flash earnings reports and integrated reports each have a matching tool in one Claude marketplace connector. A long summary of a results briefing is named in `get_financial_results_briefing_long_summary`, flash earnings report content in `get_flash_earnings_report_content`, and a long summary of an integrated report in `get_integrated_report_long_summary`. The connector that offers these earnings and disclosure tools is Speeda, whose focus is business intelligence on companies, industries and markets.